**What does `match_subject_prefix` mean in the Claude Console's authentication history? It appeared after we moved a GitHub Actions job into an environment.**

It means the `sub` claim in GitHub's identity token didn't match your federation rule, the Workload Identity Federation (WIF) rule that decides which workflow runs may obtain a Claude API access token. This is the most common GitHub Actions-side cause of a failed exchange, because the trailing segment of `sub` varies with the event:

- Branch push: `repo:<owner>/<repo>:ref:refs/heads/<branch>`
- Environment-gated deployment: `repo:<owner>/<repo>:environment:<name>`
- Pull request: `repo:<owner>/<repo>:pull_request`

A rule whose `subject_prefix` ends in `ref:refs/heads/main` won't match a job whose subject now ends in `environment:...`. Compare the rule with the format that your trigger produces.